**Making a cron job survive restarts**

A scheduled prompt in the TypeScript Agent SDK outlasts a restart when it is persisted to `.claude/scheduled_tasks.json`. That persistence is requested with `durable: true` in the `CronCreate` input:

```json
{ "cron": "30 8 * * *", "prompt": "Check the build", "durable": true }
```

The request is not a guarantee. Some sessions lack durable scheduling, and in those Claude Code takes the input anyway and produces a session-only job. The tool's output includes its own `durable` field, which reports the actual result.